Translating MCP tool schemas and results is the Go SDK's responsibility, not the developer's, when an MCP server supplies tools to the Claude API's beta tool runner. The application ranges over `session.Tools(ctx, nil)` on an open MCP session to get each tool, then makes one call per tool and checks the returned error:

```go
tool, err := mcp.NewBetaTool(mcpTool, session)
if err != nil { log.Fatal(err) }
```

The resulting `tool` is an `anthropic.BetaTool`.